The process-doc skill belongs to the Operations plugin in Anthropic's GitHub repository anthropics/knowledge-work-plugins, where it is defined in the file `operations/skills/process-doc/SKILL.md`. Its job is to document a business process as a complete standard operating procedure (SOP). The documentation includes flowcharts and a RACI matrix, a table showing who is Responsible, Accountable, Consulted and Informed for each step of the process.